The response fields of Claude Platform's telemetry destinations API include `state` and `delivery_health`. This is the API with create, list, update, delete and test requests for the telemetry destinations used by OpenTelemetry API tracing. Both fields are documented with the other response fields in its reference, in the beta part of the API reference, at `https://platform.claude.com/docs/en/api/beta/organization/telemetry_destinations.md`.